**Imperative phrasing for code edits**

Imperative phrasing directs Claude to perform an action. Current Claude models, including Claude 4.6 and later models and Claude Haiku 4.5, are trained for precise instruction following, so wording affects whether they use tools to make edits. This question sometimes produces only suggestions, even when edits were intended:

```text
Can you suggest some changes to improve this function?
```

Either of these gets the changes made:

```text
Change this function to improve its performance.
```

```text
Make these edits to the authentication flow.
```